**An older setup guide told me to put `CLAUDE_CODE_DISABLE_NONESSENTIAL_TRAFFIC=1` in the Claude apps gateway container. What was that for, and does it still matter?**

It addressed behavior from before Claude Code v2.1.227. In those versions, the gateway's host process, which is the Claude Code CLI running `claude gateway`, sent startup telemetry such as product version and platform. Setting `CLAUDE_CODE_DISABLE_NONESSENTIAL_TRAFFIC=1` in the container environment turned that telemetry off. If your image pins a version earlier than v2.1.227, keep the variable to stop that startup telemetry. From v2.1.227 on, the host process doesn't send telemetry to Anthropic. Developers' machines are a different case: there the same variable, with `skipWebFetchPreflight: true`, stops version checks and WebFetch hostname checks.